**Q: On my laptop I have fresh STS credentials exported plus an Amazon Bedrock API key in an env var. How do I make the Anthropic SDK use the STS ones?**

As things stand, it picks the API key. An Amazon Bedrock API key is a bearer token, and an SDK client for Claude in Amazon Bedrock (the `bedrock-mantle` endpoint) ranks credentials like this:

1. Whatever you pass when you create the client.
2. The `AWS_BEARER_TOKEN_BEDROCK` environment variable.
3. The client's AWS credential chain, which includes `AWS_ACCESS_KEY_ID`, `AWS_SECRET_ACCESS_KEY` and `AWS_SESSION_TOKEN`.

Exported STS values land in third place, behind the token. You can either pass those credentials directly at client creation, which beats both environment-based options, or unset `AWS_BEARER_TOKEN_BEDROCK` so that the AWS credential chain applies.